**The active user profile requirement in an EFS project**

An active user profile, one whose `programs.efs.status` is `active`, is what a platform's Enterprise Frontier Safeguards (EFS) project expects on requests to the models that EFS covers. Without one, the project refuses the request. This applies to EFS, in beta, on Claude Models on Google Cloud (Google managed). As a consequence, the platform's own traffic and traffic for end customers who don't have EFS should be sent from other Google Cloud projects.